# Briefing: Fields, Limits and Object Types in the Messages API Browser Toolset

This briefing covers three input objects of the browser toolset in the Claude Messages API, along with two related kinds of type that a developer meets beside them.

**`BrowserHoldKeyInput`, for `hold_key`.** Three fields are defined. The number in `duration` is the time in seconds to hold the key down, with a minimum of 0 and a maximum of 30. The string in `text` names the key or chord to hold. A `tab_id` is optional.

**`BrowserKeyInput`, for `key`.** Here `text` carries the key, chord or space-separated sequence to press. The optional `repeat` gives the number of times to repeat; it defaults to 1 and is bounded by a minimum of 1 and a maximum of 100. This object also takes an optional `tab_id`.

**`BrowserJavaScriptExecInput`, for `javascript_exec`.** Only two fields exist: `text`, the JavaScript to execute in the page context, and the optional `tab_id`.

All three objects have a string named `text`, though its content depends on the action. The following inputs sit at the upper limits for `hold_key` and `key`:

```json
{"duration": 30, "text": "ctrl+a"}
```

```json
{"text": "BackSpace", "repeat": 100}
```

**Who made the call.** An input travels inside a tool use block, such as `BrowserKeyToolUseBlock`. The block's `caller` field has the type `ToolUseCaller` and identifies the party that invoked the tool call. The two possibilities are the model directly and a server tool acting on its behalf.

**Config overrides.** Besides inputs and tool use blocks, the API has per-action objects for config overrides. `BrowserKeyConfig` belongs to `key`, `BrowserJavaScriptExecConfig` to `javascript_exec`, and `BrowserHoverConfig` to `hover`, the action that moves the cursor without clicking.